Traffic with gaps in it, such as a study helper that goes unused between classes, can leave the first Claude API request after each gap slower than the ones that follow. Prompt caching has three answers to this pattern: keep-alives, pre-warming and a longer cache duration. None of them is free, as all three are billed. If requests arrive steadily, or the cached prefix of the prompt is short, there is no gain to collect and the techniques should be skipped.